**A teammate says Claude Managed Agents is identical everywhere, so we can paste the tutorial steps straight into our Amazon Bedrock project. True?**

Your teammate is mistaken. The general Claude Managed Agents guides are written about the Claude API, and some of their steps do not carry over as written to the beta on Amazon Bedrock. Read through the Bedrock differences first, and then follow a guide with those differences in mind.

A few examples show why this matters. Amazon Bedrock has no environments API, no Skills API and no Files API for Claude Managed Agents. A new agent needs an inference profile ID and an IAM role. MCP servers are AgentCore Gateways, which are named by Amazon Resource Name (ARN) instead of by URL.